Claude Opus 5 was singled out by Kate Hostetler, Senior Product Marketing Manager at Miro, when Anthropic asked how she evaluated Claude models. She said she had personally cross-tested every frontier model and that what separates Claude, and Claude Opus 5 specifically, is judgment. In her view Claude is strongest in long-running, multi-step work where other models lose the thread. She added that it challenges her when her logic is loose, flags when the strategy is off and tells her what she needs to hear.